`ant profile set` edits the config keys of an existing profile in the Claude API's `ant` CLI, and `scope`, the profile's OAuth scope set, is one of them. The edit follows the same rule as other profile config edits: it takes effect only after a fresh login under that profile.

```sh
ant auth login --profile <name>   # needed before the new scope set applies
```